**Surely a small prompt edit doesn't need the same scrutiny as switching Claude models? We'd like to fast-track the little changes in our cost project.**

There's no fast track. In an eval-driven cost-reduction search on a Claude-powered app, the adoption gates treat every candidate alike, whether it is a prompt edit, a cut in effort level or a model swap. Before any of them replaces the incumbent (your current configuration), it must pass three pre-registered checks. Its held-out score has to land within a named quality band of the incumbent's. Its cost has to be strictly lower, beyond a registered margin. The mechanism you predicted for the saving has to appear in the measurements. A one-line prompt deletion that misses a gate is rejected exactly as a model swap would be.